**Live transcription callbacks in the Zoom Video SDK Windows delegate**

`onLiveTranscriptionStatus` is one of five live transcription callbacks on the Zoom Video SDK's `IZoomVideoSDKDelegate` for Windows, fired when transcription status changes. `onLiveTranscriptionMsgInfoReceived` and `onOriginalLanguageMsgReceived` each receive an `ILiveTranscriptionMessageInfo*`. `onLiveTranscriptionMsgError` receives the spoken language and the transcript language, and `onSpokenLanguageChanged` completes the group.

```cpp
void onLiveTranscriptionStatus(ZoomVideoSDKLiveTranscriptionStatus status) override {}
void onLiveTranscriptionMsgInfoReceived(ILiveTranscriptionMessageInfo* info) override {}
void onOriginalLanguageMsgReceived(ILiveTranscriptionMessageInfo* info) override {}
void onLiveTranscriptionMsgError(ILiveTranscriptionLanguage* spokenLanguage,
                                 ILiveTranscriptionLanguage* transcriptLanguage) override {}
void onSpokenLanguageChanged(ILiveTranscriptionLanguage* spokenLanguage) override {}
```